Seeing several read steps on one large Excel sheet is normal behavior. The cause is a cap of 2,000 cells with data on what one read returns to Claude for M365, the Claude add-in that works inside Office apps. A sheet with 10,000 cells of data, for example, exceeds that cap and has to be read in multiple steps.